`nonce` is a recommended parameter in an authorization request for signing in with Claude (beta). The app supplies a random value no longer than 512 characters, and `auth.claude.com` returns that value inside the ID token. The parameter is not required, but an app that does send a `nonce` should check the one that comes back.